# Worked example: scopes for a Zoom Events on-demand channel

A developer is building a tool that runs a Video On-Demand (VOD) channel in Zoom Events. To find the granular OAuth scope for each API call, the developer consults the granular scopes reference in the Zoom plugin for Claude, part of Anthropic's knowledge-work-plugins repository. Every scope named here is also listed there with an `:admin` variant.

**Stage 1: the channel.** Create VOD channel takes `zoom_events:write:vod_channel`, and Get VOD channel details takes `zoom_events:read:vod_channel`. Showing all channels through List channels calls for a differently named scope, `zoom_events:read:list_all_vod_channels`. One scope, `zoom_events:update:vod_channel`, covers two endpoints: Update VOD channel and VOD channel actions.

**Stage 2: the videos.** Add VOD channel videos uses `zoom_events:write:vod_channel_videos`, and List VOD channel videos uses `zoom_events:read:list_vod_channel_videos`.

**Stage 3: registration.** The tool reads the questions through Get VOD Registration Questions with `zoom_events:read:vod_registration_questions` and edits them with `zoom_events:update:vod_registration_questions`. The VOD channel registration endpoint uses `zoom_events:write:vod_registration`, and List VOD Registration uses `zoom_events:read:vod_registrations`.

**Stage 4: cleanup.** Removing one video and removing the whole channel have separate scopes. Delete VOD channel video is mapped to `zoom_events:delete:vod_channel_videos`, and Delete VOD Channel is mapped to `zoom_events:delete:vod_channel`.

A smaller version of the tool that only lists channels, the videos of a channel and its registrations calls three endpoints, whose base scopes are:

```
zoom_events:read:list_all_vod_channels
zoom_events:read:list_vod_channel_videos
zoom_events:read:vod_registrations
```